Priya runs a five-person legal department at a logistics company. Her team has been asking whether an AI model could help with their workload, and she has less than an hour this week to find out what that would look like in practice.

Anthropic offers an on-demand webinar for this question, titled "How legal teams can get started with Claude." It runs 45 minutes and is presented by Robert Mahari, Head of Claude for Legal at Anthropic. In it, Mahari shows how Claude supports legal work, from contract review to research and drafting.

Because the session is on demand, Priya can watch it when her calendar allows. It also covers ready-to-use artifacts meant to get a team started quickly, and how Claude works in tools such as Word and Outlook.